A patent-search product lets users pick among five Claude models from a dropdown, and its developer is about to write five sets of size checks, expecting cheaper models to accept shorter documents and return shorter answers.

A single pair of limits covers them. Claude Fable 5, Claude Fable 5.2, Claude Opus 5.6, Claude Sonnet 5.6 and Claude Haiku 5.5 each have a context window of 1M tokens and a max output of 128K tokens. Changing the dropdown among these five alters price, default effort or knowledge cutoff, but not those two sizes.

The 128K figure has a specific scope: it is the limit for the synchronous Messages API. The Message Batches API allows longer output on certain models with a beta header, which is a separate limit.